A note left by a former colleague still says "ask Greg before touching" on the setup that gives a museum's cataloguing script its Anthropic tokens. Léa, the museum's systems administrator, wants the note gone.

The setup is a federation rule, and the note is its `description`. In the Claude API's Update Federation Rule endpoint, `POST /v1/organizations/federation_rules/{federation_rule_id}`, called with an `org:admin` OAuth token, that parameter behaves in three ways. A string of up to 2000 characters replaces the description. Omitting the field leaves it unchanged. Sending `null` clears it, and the field is then stored as an empty string:

```json
{"description": null}
```

If the rule uses a well-known shared issuer (GitHub Actions, GitLab, Buildkite, Terraform Cloud, Google) and its stored `match` doesn't constrain tenant identity, this request must also supply a conforming `match`.